**Q: As an owner of our Claude organization, I want people to be able to pass a skill to a couple of teammates. I thought the only way was publishing it to the directory. Is that so?**

No, publishing isn't the only route. Claude organizations have Skill sharing, which is separate from the Publishing setting. Skill sharing lets people share both skills and plugins with specific colleagues without publishing them to the directory.

Publishing, set in the "Policy" tab of Organization settings > Plugins & skills, controls whether people can publish to the directory. Items shared directly don't appear in the directory. They go straight to the recipient's skills list, and shared plugins are listed under "Shared with you" in Customize > Plugins.